**Can my gateway just label every streaming response to Claude Code as `text/event-stream`? We serve both Anthropic-style and Bedrock-style routes.**

No, the correct `content-type` depends on the API format of the route. Streamed responses in the Anthropic Messages format should carry `text/event-stream`. Responses in the Amazon Bedrock format should carry `application/vnd.amazon.eventstream`, and your gateway must leave that value unmodified.

The Bedrock side is strict: if Claude Code receives any other content type on an Amazon Bedrock-format response, the request fails. A blanket rule that rewrites everything to `text/event-stream` would therefore break your Bedrock route, so keep the two cases separate in the gateway configuration.